Research agents that feed their work to portfolio construction agents illustrate how a financial institution can move beyond single agents to agent teams. Anthropic recommends making that move gradually, with simple workflows in place before any complex orchestration is tried. The example and the ordering both come from Anthropic's financial services guide to building autonomous AI agents, which places agent coordination in Phase 2 of its implementation roadmap, "Expand strategically."